**Artifact tool size limit in Claude Code 2.1.348**

The Artifact tool in Claude Code publishes pages and files, and version 2.1.348 raised the maximum size of what it can publish to 23 MiB. The earlier limits depended on the type of item: pages and text files were capped at 16 MiB, and other files were capped at 15 MiB.